**Advice that ignores the executor's plan: a possible cause**

A coding agent consults a stronger Claude model, and the guidance seems unaware of the agent's intended approach. Check where that approach was written. Content that appears only in the executor model's thinking blocks might not be passed along, so it isn't safe to count on it. The material the advisor model does get is the executor's text so far in this turn, prior turns and tool results, the tool definitions and the system prompt. Those items make up the transcript in the beta advisor tool.